**`Couldn't finish removing your saved GitLab` in Claude Code**

A Claude Code message containing `Couldn't finish removing your saved GitLab` reports that the removal did not complete. The fix is manual: revoke each token yourself at the service that issued it. When more than one token is involved, every one of them needs to be revoked at its own issuer. The message and its fix apply to the Claude Code CLI, the Desktop app and cloud sessions alike.